# Questions and Answers on Wiz's pypdf-to-Go Migration

The answers below draw on Anthropic's customer story about Wiz, a cloud security company that ported the Python PDF library pypdf to Go with Claude Code. The story names no specific Claude model version.

**Why did Wiz pick Claude Code for the port?**
When software engineer Liron Levin evaluated tools for the migration, Claude Code's contextual understanding was the differentiator. "Its problem-solving abilities are on another level compared to other tools," he said.

**How quickly did working code appear?**
Levin started on a Saturday and had basic functionality running against hundreds of test PDFs within one hour of prompting. Roughly ten hours of iterative development brought the library to the point of handling all 500 of his pathological test cases.

**Did Claude see customer files during production debugging?**
It did not. Under Levin's technique, named "polymorphic zero-knowledge debugging," Claude Code wrote a diagnostic tool that pulled only structural, non-sensitive information from a problem file. The tool ran in a secure sandbox, and Claude received only redacted output. Five to ten iterations per file let Claude identify and fix bugs, and 20 to 30 distinct issues were resolved.

**What did owning the code make possible?**
Wiz's Data Security Posture Management team merged its fragmented parsers into one codebase that behaves consistently across CLI tools, cloud buckets, and virtual machines. It could also patch shortcomings it could not fix in the open-source library, including inadequate Hebrew language support.

**Does Wiz use Claude beyond Claude Code?**
Yes. Its broader AI platform, including the ASKI agentic platform and the Mikaii assistant, is built on Claude models accessed via Amazon Bedrock.